Kurtis Van Gent of Google and David Soria Parra of Anthropic are the two leads of the MCP Core Primitives Working Group, a Model Context Protocol community group. On GitHub, Van Gent is @kurtisvg and Soria Parra is @dsp-ant. Each also champions one work item: Van Gent has tool result shape, and Soria Parra has tool result stability. The charter of 2026-11-11 listed both terms as to be confirmed.